A contributor to the Anthropic SDK for TypeScript who wants to work where the code generator will not change anything has two places to look. The contributing guide of anthropics/anthropic-sdk-typescript promises that the generator never modifies what is inside `src/lib/` or `examples/`. For sample programs, existing files may be edited freely and new ones added in the `examples/` directory.